A backend developer at a small travel startup is evaluating a provider of mobile data plans for trips abroad. His systems work through REST calls, and he wants to know whether a purchase can be made directly that way and which protocol he would have to read up on.

Saily, an eSIM store covering 190+ countries and listed as a plugin in the Claude marketplace, names one. Its listing says that the Saily MCP server supports the Machine Payment Protocol (MPP) for direct REST-based purchases, so MPP is the protocol for him to study.

MPP sits beside the other purchase routes that Saily describes. Agents can complete purchases using Shared Payment Tokens (SPT) via Stripe's agentic commerce infrastructure, or users can be redirected to the Saily website to complete checkout. For authentication, the server supports OAuth 2.1 with PKCE.